**Caching or trimming first? Long prompt, Claude API, re-read on every call.**

Caching first. When the wait comes from a long prompt that is read again on each call, the first step is prompt caching, with the static content placed at the start of the prompt. Cutting input tokens is the second step, taken once caching is in place. It has two forms: trim content that the task doesn't use, or defer it so that it isn't sent up front. A reference section that a given task never consults is a candidate for either. Both forms change what the model sees, so run your eval and confirm that quality held and the wait fell before you count the shorter prompt as a win.